**Our logs are huge. Does Claude Code have to read the whole file to find the errors?**

*We're talking about 10,000 lines, and I only care about the failures. Is there some way to filter first?*

There is: a custom hook. Hooks in Claude Code can preprocess data before Claude ever sees it. For a 10,000-line log file, a hook can grep for `ERROR` and hand back just the lines that match, so Claude never reads the rest. That takes the context involved from tens of thousands of tokens down to hundreds.

Since Claude Code's token costs scale with context size, the smaller input lowers what you spend. The same idea works for test runs, where a hook can trim the output to its last 100 lines.